**Will switching to Enterprise Frontier Safeguards throttle us, raise our API prices, or make the models answer differently?**

None of the three. Enterprise Frontier Safeguards (EFS), the beta Zero Data Retention offering for Claude's most capable models such as Claude Fable 5.2, doesn't change model behavior, API pricing, or rate limits. Anthropic also doesn't charge for EFS itself.

The cost that does appear comes from your cloud provider. EFS requires a bucket in your own cloud account to receive Sealed Safety Data (encrypted prompts, responses, and model reasoning), and your provider bills that storage as usual. Expect its normal charges to include reads, writes, and data egress.